**Q: I've used plenty of automation platforms, and I assume the CodeWords plugin only gives Claude a tool to start a workflow, with nothing for stopping one or looking at logs. Correct?**

That assumption is mistaken. The CodeWords plugin for Claude lists five workflow tools on its Claude marketplace page:

```
run_workflow
cancel_workflow
get_workflow_requests
get_workflow_logs
get_workflow_output
```

So `run_workflow` is accompanied by `cancel_workflow`, and three more tools are named for a workflow's requests, logs, and output: `get_workflow_requests`, `get_workflow_logs`, and `get_workflow_output`. A workflow here is one of the automations that CodeWords says you can build, deploy, and run directly from conversation.